After year one of an auto-renewing contract, the original term end no longer yields a correct cancel-by date. A register therefore has to roll forward. In renewal-tracker, a skill in the commercial-legal plugin of Anthropic's claude-for-legal repository, `initial_term_end` is kept as history while the deadlines derive from `current_term_end`. Once a renewal fires with no notice given, Claude proposes new values for `current_term_end`, `cancel_by_effective` and `send_by_effective` and asks the user to confirm them.